**The meeting slowed down after a redesign**

After her team restyled a tutoring app and reworked its React components, front-end developer Lena noticed that the embedded Zoom meeting had become sluggish. She suspects her own page, but needs specific things to inspect.

The Zoom plugin for Claude, in Anthropic's knowledge-work-plugins repository, gives two practical checks in its reference "Web: Performance and CPU (Meeting SDK)".

First, confirm that the meeting container, the page element holding the meeting, is not constantly re-rendering. The reference names React state loops around the Zoom root as a cause to look for.

Second, check for global CSS resets that impact layout and cause expensive reflows, meaning repeated recalculation of the page's layout by the browser.

Both checks fit the reference's general advice to avoid extra DOM and layout work around the meeting container, since browsers rendering multiple videos are already CPU-heavy.